**Abort or use pre-configured values: the end of failed MCP discovery**

"Abort or use pre-configured values" is the last branch of protected resource metadata discovery in the example flow of the Model Context Protocol (MCP) specification 2026-07-28. An MCP client reaches it after the `401` response gave no `resource_metadata` URL, the sub-path metadata such as `/.well-known/oauth-protected-resource/mcp` was not found, and the root `/.well-known/oauth-protected-resource` was not found either. The client then either stops or continues with values that were configured in advance.